# Design note: identifiers in Claude for M365 and where each one lives

Claude for M365 keeps small identifying values in two places: the browser's local storage on the device, and the Office document itself.

**Local storage** is scoped to the browser profile. Next to settings, onboarding and terms flags, and the active sign-in profile, it holds a per-installation identifier and a one-way hash of the user's Entra ID object ID. Chat history can be keyed to either of the two. For organizations with sensitivity label checks on, it also records the IDs of the linked Microsoft Entra tenants, the IDs of the labels the organization blocks, and when the add-in last checked them.

Two leftover values may appear in the settings. Add-in versions from early December 2026 saved the Claude account's ID and a one-way hash of the Entra ID object ID last seen on the device. Current versions neither use nor update them, yet both remain with the settings, including after sign-out.

**The document** receives add-in settings in Excel, PowerPoint, and Word:

- `claude.fileId` is a random identifier written when the task pane opens. It lets the add-in recognize a file after a rename or Save As and reopen the user's latest conversation in it; in a copy or a renamed or moved file, the pane offers that conversation rather than reopening it.
- `Office.AutoShowTaskpaneWithDocument` requests that Office open the Claude pane with the document. Microsoft supports this only for centrally deployed or sideloaded add-ins, and only for people who already have that add-in.

**Both places** can hold `claude.trackingSwitchedOn`. Claude for Word writes this random identifier into a document while it temporarily turns Track Changes on to apply a batch of suggestions, mirrors it in local storage, and removes the document's value once Track Changes is back off.